**Q: We're on the Enterprise Admin Console and plan to push `bootstrapEnabled` as `false` to every Claude Desktop device during the outage. Will it work everywhere, and should I warn users about anything?**

It works only on devices whose profile sets `bootstrapUrl` to the console's address. A device that moved to the console when its user signed in ignores `bootstrapEnabled` and keeps waiting for the console.

Do warn users. They lose unsent messages when Claude Desktop stops using the console, and again when it returns to the console, so have them save those messages outside the app before each restart. At both restarts, the app can also delete the built-in browser's saved tabs, addresses, and website sign-ins.